Retrying is the right response when your request collides with another change to the organization's endpoints. An admin might edit an endpoint in the Claude Console at the moment your deployment job updates a different one under `/v1/organizations/webhooks`. A request caught in a simultaneous change like this returns a `409`, and you send it again. The behavior belongs to organization webhooks, a beta feature of the Claude API that requires the `anthropic-beta: webhooks-2026-10-07` header.